Thirteen current labels and three from retired categories sit on a Claude project at a greenhouse grower. The developer wants to add a "crop" label and assumes that the retired ones no longer take up room.

They do. With project tags in the Admin API (beta, header `ce-project-tags-2026-10-09`), a project may have at most 16 tags after a request, and tags whose tag key (the label category) is archived count toward the 16. This project is already full. Removing the value of an archived key is still allowed, so the developer clears one of the three old tags through `POST /projects/{claude_project_id}/tags` to free a slot.

The crop choices have far more space. A tag key's list holds up to 250,000 active values, which covers the grower's few thousand plant varieties.